On macOS, the now-closed Claude Science desktop app appears as **Claude Science** in the **Applications** folder, or in the **Applications** folder inside the member's home folder. Where its program runs from depends on how it opens. In a browser tab, it runs from a copy at `~/.claude-science/bin/claude-science`. In its own window, it runs the program from inside the app.